# Questions about growing a limited Claude Tag rollout

These answers apply when Claude Tag, the Claude app for Slack, has been limited to chosen channels: **Respond in all channels** is off on the **Slack** page under **Claude's access > Channels**, and only selected channels are switched on.

**Can a member widen the rollout by inviting the app elsewhere?**
No. Claude says nothing in a channel that wasn't chosen. Someone who mentions `@Claude` there receives a notice that Claude is disabled in the channel, with no answer to the request. Slack Connect channels, which are shared with another company, are the exception, and Claude posts no notice in them.

**Will auto-join patterns add channels on their own?**
Not while the new channel's workspace follows the off state on the **Slack** page. An auto-join pattern normally makes Claude join a public channel with a matching name when it's created or renamed, but under the off state Claude doesn't join.

**How does an admin add a channel later?**
Invite Claude to the channel in Slack. Then open the channel's page and turn on **Enable Claude Tag in this channel** at the top of the **General** tab. An Owner or a Claude Tag admin can change that switch.

**Does limiting channels also limit people?**
That is the job of the restriction toggle under **Access** on the **Slack** page's **Advanced** tab, which an Owner changes. On Enterprise it's labeled **Restrict to roles with Claude Tag access**, and on Team it's **Restrict to your organization**. While it's off, anyone in the connected workspace can use Claude, even without a Claude account.

**How is cost contained as channels are added?**
Set a per-channel spend limit to cap what a channel spends.